**From a tool's schema to a `tool_use` block**

A tool on the Claude API is described by a name, a description and an `input_schema` that lists the arguments it accepts. When Claude decides to call the tool, it returns a `tool_use` content block whose `input` fits that schema. The Claude Cookbook calculator recipe of April 3, 2024, written for the Anthropic Python SDK with the model set to `claude-opus-4-1`, defines this tool:

```python
tools = [
    {
        "name": "calculator",
        "description": "A simple calculator that performs basic arithmetic operations.",
        "input_schema": {
            "type": "object",
            "properties": {
                "expression": {
                    "type": "string",
                    "description": "The mathematical expression to evaluate (e.g., '2 + 3 * 4').",
                }
            },
            "required": ["expression"],
        },
    }
]
```

The user in the recipe's third example wrote no formula, only "What is 15910385 divided by 193053?" According to the recorded output, Claude first wrote a text block with its reasoning wrapped in `<thinking>` tags. There it noted that the calculator suited the request because it handles division, that `expression` was the single parameter needed, and that the user had already provided everything required for it.

The call that followed expressed "divided by" as `/`, so the one required string became `15910385 / 193053`. The full block carried `type='tool_use'`, the tool's `name` (`calculator`), an `input` object of `{'expression': '15910385 / 193053'}` and an `id`, in this case `toolu_01BfnN4LKp7oPRgmRzWeYdBG`. The key in `input` is the property name from the schema, which lets application code read the value as `tool_input["expression"]`, where `tool_input` is the block's `input`.